**Euromonitor Passport connector in Claude: what are its answers based on?**

Its answers are grounded in two things from Euromonitor International's Passport service: proprietary data and expert analysis. A user asks a market question in natural language, and the Euromonitor Passport connector answers from that material. The answers come with traceable citations, meaning references that lead back to the Passport material behind them. The Claude marketplace listing gives the reason for those citations as letting users "verify every insight at the source." The connector works for holders of an active Passport subscription that covers the industries and geographies they ask about.